**Q: My MCP resource is marked `application/json`. Do I have to turn my Python list into a JSON string before returning it?**

No. The Python SDK for the Model Context Protocol (MCP) serializes the return values of resource functions automatically, so no manual conversion to a JSON string is needed. A resource function is the function you decorate with `@mcp.resource()` to expose data to clients.

This example returns a plain Python list of the keys in `docs`, the server's collection of documents:

```python
@mcp.resource(
    "docs://documents",
    mime_type="application/json"
)
def list_docs() -> list[str]:
    return list(docs.keys())
```

The body contains no encoding step. `mime_type` hints to the client what format to expect, and the SDK handles the serialization.